Priya runs the cloud platform team at a logistics firm that uses Claude on Google Cloud's Agent Platform. She tracks which encryption key and which storage bucket each region uses in a hand-kept spreadsheet, and it keeps going stale.

The Claude API has a beta endpoint for this, Get Google-Managed Project Data Controls. It returns a Google Cloud project's encryption keys and storage buckets for Claude on Agent Platform, together with each region's status, so a script can refresh her overview from live settings:

```http
GET /v1/organizations/providers/google/projects/123456789012/data_controls
anthropic-beta: google-managed-data-controls-2026-09-01
```

One condition comes first: her organization must have proved that it owns the Google Cloud project whose number appears in the path. The response is a `BetaGoogleManagedProjectDataControls` object, with keys under `cmek` and buckets under `storage`.